**I built the `roll_dice` server from the "Build your first MCP server for Claude" quickstart. I figured the MCP SDK handles login for me, so can I host it as is and hand out the URL?**

No. That quickstart server, written in JavaScript with the MCP TypeScript SDK, has no sign-in. Anyone who can reach it can call its tools. In the quickstart it listens on your own machine at `http://localhost:3000/mcp` and you call it from Claude Code. To use it on claude.ai, in the Claude desktop and mobile apps, or in Cowork, you host it at a public HTTPS URL that is reached over the internet. Add authentication for the connector before real users connect, including when you grow the quickstart code into your own product's tools.